A backend developer has added event subscriptions to a Model Context Protocol (MCP) server for a warehouse inventory system. A colleague writing the client asks how it is supposed to know, before trying to subscribe to anything, that this server offers them at all.

MCP Events, an official extension in Beta, handles this through capability negotiation, the step in which each side states what it supports. The server advertises the extension's identifier in its `server/discover` capabilities:

```
io.modelcontextprotocol/events
```

The colleague's client looks for that string in the server's capabilities. The client may also declare the same identifier in its per-request capabilities; for the client, the declaration is optional. Once the client has seen that the server advertises the extension, it moves on to discovery and calls `events/list` to learn which event types the inventory server offers.